**Q: I turned on `sandbox.enabled` in my Claude Code user settings, and now the sandbox is active in all my repos. I thought it was set per project. Is this a bug?**

It's intended. Claude Code 2.1.359, released January 5, 2027, changed `sandbox.enabled` in your user settings so that it applies in every project. The sandbox limits what Claude Code's commands can reach, such as sites and writable folders.

You don't have to remove the setting from your user settings to make an exception. Open Claude Code in the project where you want the sandbox off and run this there:

```
/sandbox
```

That turns it off for that one project. To confirm that you're on 2.1.359 or later, run `claude --version`.